To separate a real prompt improvement from a lucky build, you first need to know how much the score shifts when nothing is edited. In a Claude-powered app whose prompt produces a memory store, retrieval index or synthesized corpus that the eval reads, regenerate the baseline two or three times from identical prompt text before hill-climbing starts, then apply one scoring procedure to each result. A later one-edit gain smaller than the gap among those scores has not cleared the floor. These repeated baseline builds are called no-change rebuilds.